**We're porting an app from the Claude API to Claude in Microsoft Foundry. It sends `inference_geo: "us"` today. How do we get the same behavior, and do we escape the surcharge by moving?**

On Claude in Microsoft Foundry, the equivalent is a deployment type. Deployments hosted on Azure can use US Data Zone Standard, which keeps inference within the United States and corresponds to `inference_geo: "us"` on the Claude API.

The surcharge follows you: Foundry deployments of that type pay the same 1.1x pricing multiplier. What changes is the invoice. Foundry bills through the Azure Marketplace, where Anthropic rates your token usage in USD and converts it to Claude Consumption Units (CCUs) at $0.01 USD per CCU.